The diff drawer in the claude-api skill's full eval report viewer opens when a non-baseline row of the Summary table is clicked. It should display a diff and a rationale for that variant. An empty drawer means the variant's `change.md` / `change.patch` files are missing. When a report has more than one variant, each non-baseline row is clicked in turn before the report is handed over.